A college student writing a personal essay about her heritage has found a family history tool for Claude and opened its page, but she isn't sure what to click or what to type first. The tool is AncestralFire, a genealogy plugin in the Claude marketplace, and its listing gives the steps in order. She presses Add, then presses Connect, then opens a new chat. In that new chat, the listing suggests two opening questions: she can ask about a grandparent, or she can ask "Who's in my family?" Since she knows her grandfather's name, she starts by asking about him. The listing notes that naming one or two grandparents is a free way to start, with no external accounts needed.